**My company reaches Claude two ways, through the Claude API and through Google Cloud (the Anthropic managed option). Is it the same contact for requesting ZDR on both?**

No, the contact for zero data retention (ZDR) depends on the platform. For the Claude API, reach out to the Anthropic sales team at https://claude.com/contact-sales. For Claude Models on Google Cloud (Anthropic managed), go to your Anthropic account representative, who is also the contact for Claude Platform on AWS. Should you later add Claude in Microsoft Foundry, that platform is handled separately: Anthropic's guidance titled "Legacy ZDR on Claude in Microsoft Foundry" covers it and also says where ZDR is enabled there.